The pull request has merged, and a spreadsheet add-in now registers each subscriber with Anthropic and tags their Claude API calls. The engineer is about to close the ticket, although the add-in calls Claude from a formula helper, a chart explainer and an overnight cleanup job written by someone else.

One setup step remains. The merged work was the first step of setting up user profiles: creating a profile for each end customer (each subscriber using Claude through the add-in) and sending the profile's ID on every request made for them. The second step is to check that end customers' requests carry a user profile ID. For this add-in, that check covers all three code paths. The ID is what lets Anthropic tell a subscriber's traffic apart, so that a restriction or ban can apply to one profile instead of the whole organization.